A `ValidationException` about credentials from the Amazon Redshift Data API usually points to an incomplete IAM setup. The redshift-api skill in Anthropic's claude-tag-plugins repository says the typical cause is that the `redshift-data:*` permission is present while the credential-retrieval permission is not. Depending on setup, that second permission is `redshift:GetClusterCredentials` (or `GetClusterCredentialsWithIAM`), `redshift-serverless:GetCredentials` or `secretsmanager:GetSecretValue`.